The file given to `claude remote-control --settings` in Claude Code has to stay as it was when the Remote Control server started. If it changes afterward, sessions won't start from it, and the terminal running the server shows:

```text
Session failed: Error: The settings file /path/to/settings.json has changed since Remote Control started, so this session did not start.
```

To adopt the file as it is now, stop `claude remote-control` and run the same command again. To keep the original settings, put the file's contents back as they were, and rerun the command if the server has exited.